**`.local.md` workflow state files**

A `.local.md` file such as `.claude/plugin-name-workflow.local.md` is the plugin-specific place where the advanced-workflows reference of the plugin-dev command-development skill (in Anthropic's claude-plugins-official repository) recommends storing the state of a Claude Code slash-command workflow. The template file opens with YAML frontmatter, a block of key-value fields between `---` lines, and continues with a Markdown body that lists the current stage, the completed steps and the pending steps.

```markdown
---
workflow: deployment
stage: testing
started: 2025-01-15T10:30:00Z
environment: staging
branch: feature/new-api
commit: abc123def
tests_passed: false
build_complete: false
---
```